**Why `xargs rm` runs unchecked while a commit gets held**

A deletion hidden behind `xargs rm`, `find -delete`, `eval`, `bash -c "..."`, `$(...)`, an alias or a script that calls `rm` passes without a prompt. So does one wrapped as `timeout 5 rm`, `doas rm`, `time -p rm` or `env -i rm`. Meanwhile a harmless commit with `; rm -rf` in its message is paused. Both outcomes are listed limitations of Blast Radius, the Claude Code mod for previewing risky commands, which looks at the text of a command without fully parsing shell.